**Q: I'm new to legal ops, so forgive me if this is basic. Am I right that Anthropic's contract reviewers can ask Claude questions inside the document itself?**

You are right. For contract redlining, Anthropic's legal team configured Claude to work inside Google Docs and to comment with suggested edits in real time. A reviewer can ask directly in the document whether a piece of language meets the company's standard and get an immediate answer. Anthropic describes this in-document setup for Google Docs, while the workflow's comparison of document versions covers both Google Docs and Microsoft 365.